**Design note: monitoring scheduled deployments with webhooks**

Our scheduled jobs run as deployments in Claude Managed Agents (beta, `managed-agents-2026-04-01`), each creating a session when its cron expression fires. The monitor is driven by webhook events instead of a polling loop.

*Inputs.* Two event families matter. `deployment_run.*` events report that a scheduled run started, succeeded or failed. `deployment.*` events report lifecycle changes: created, updated, paused, unpaused, archived and deleted. A run event carries the run ID as `data.deployment_run_id`, which the Python handler looks up to learn the failure type:

```python
run = client.beta.deployment_runs.retrieve(run_id)
```

*Failures that leave the schedule running.* Watching only for paused events would miss two cases.

- With `session_rate_limited_error`, the platform records the run straight away, makes no retry, and waits for the next occurrence. One such run means one firing produced no session. The monitor needs no handling for rate limits on API calls within a session, since the session deals with those.
- With `session_creation_rejected_error`, a run could not have the async tools that the deployment enables through its `async_tools` setting. No pause follows. The monitor counts repeats, and if runs keep failing for this reason, the operator updates the deployment with `async_tools: {type: "disabled"}`.

*Blind spot.* Manual runs produce no `deployment_run.*` events. An operator who calls `client.beta.deployments.run(id)` to try out a fix gets a session right away and a run record marked `trigger_context.type: "manual"`, even on a paused deployment. The monitor will not hear about that run from a run event, so the operator checks it through `client.beta.deployment_runs.list(deployment_id=...)`.